**Three manual breakpoints plus automatic caching: am I at the ceiling?**

*My Claude request marks the tool definitions, the system prompt and an examples block, and sets `cache_control` at the top level. Tempted to mark a reference document too.*

You're at the limit now. A request has 4 cache breakpoint slots. The breakpoint that automatic caching places, triggered by your top-level `cache_control`, occupies one of them, so at most 3 explicit block-level breakpoints fit beside it.

Marking the reference document would make 4 explicit breakpoints. The API would then return a 400 error, because no slot remains for the automatic one. To add that marker, either remove one of your three existing markers or drop the top-level field and rely on 4 explicit breakpoints alone.